At a small consultancy, Daniel wants a research helper that searches the web and writes briefs. He would start it in the browser, but the partners may later ask for it in Teams or WhatsApp, and he hopes to avoid a rewrite.

The `chat-sdk/` quickstart in Anthropic's claude-quickstarts repository puts a research analyst, running on Claude Managed Agents, in a browser chat with Vercel's Chat SDK. Each conversation is one persistent session, and the conversation ID is the session ID. The analyst researches with web search and streams the final brief token by token over the same held response, using session `event_deltas` previews, while a live feed shows the tool calls. No third-party credentials are needed. When the partners ask for another channel, Daniel swaps the adapter: the same handler moves to Slack, Teams, Discord, Telegram, or WhatsApp.